**MCP URL-mode elicitation in Claude Code**

MCP URL-mode elicitation is a feature that lets an MCP server ask Claude Code to open a browser-based flow. Claude Code 2.1.281 added it for connections that use the 2026-07-28 protocol. When the server has no way to confirm that the flow has been completed, Claude Code leaves no waiting dialog on screen.